A network diagram at a furniture manufacturer lists the mail relay only by its numeric address. The developer of the factory's parts-ordering agents typed that number in, although the relay's certificate is issued for `smtp.example.com`.

The setting involved is `mail.host` (environment variable `CMA_MAIL__HOST`) on a self-hosted Claude Managed Agents server. It is required, and it identifies the SMTP server that carries risk detection alerts, the emails about high-risk sessions and paused agents. Either a hostname or an IP address is accepted, but the SMTP server's certificate must match the value. Here the matching value is the name on the certificate:

```yaml
mail:
  host: smtp.example.com
  from: cma-server@example.com
  recipients:
    - alerts@example.com
```

The value never includes a port, because `mail.port` holds that. On Docker Compose, the full hostname is needed. Both Docker Compose and Kubernetes deployments keep this setting in the settings file.